**A whiteboard turned into the wrong to-do list**

After each planning meeting, Yuki's team tool sends a whiteboard photo to Claude Opus 5.6 on the Claude API and gets back a task list. This week the owners were matched to the wrong tasks, and her instinct is to resend the same request until it works.

When an image interpretation from Claude seems wrong, a three-step sequence applies:

1. Ensure the image is clear, high-quality, and correctly oriented. Yuki finds the photo was sideways and has it retaken upright.
2. Try prompt engineering techniques. She explains in the prompt that initials to the right of a task mark its owner, and places the image before the text.
3. If the issue persists, flag the output with thumbs up/down in claude.ai or contact the support team at https://support.claude.com/.